**Q: I like talking to Claude Code, but the voice key is the spacebar, and I also need that for typing. Am I stuck with it?**

No, the key can be changed. Claude Code 2.1.71, released March 7, 2026, added a keybinding named `voice:pushToTalk` that makes the voice activation key rebindable. You set it in `keybindings.json`. Space is only the default.

For your situation, choose a combination of a modifier and a letter, such as `meta+k`. Combos of that kind have zero typing interference, so the voice key no longer overlaps with a key you use for text. The keybinding needs version 2.1.71 or later, which `claude --version` will confirm.